**File names vanished from the Compliance API Activity Feed**

*My report used to show `filename` and `title` from the feed. They're blank now, even for old events. How do I get them back?*

The feed stopped returning them on September 24, 2026. The Claude Compliance API Activity Feed no longer includes file names, project document names, or artifact titles. On file, project document, and artifact activities, `filename` and `title` are always empty or omitted, and that includes activities recorded before the change, so fetching old events again won't restore them. Take the ID on the activity and look up the name or title separately, using a Compliance Access Key with the `read:compliance_user_data` scope.